# Questions for organization Owners about Claude Code cloud session access

Claude Code cloud sessions run on cloud infrastructure and can be started from claude.ai/code. These questions come up on Team and Enterprise plans.

**A member sees "Claude Code isn't available on your account". Who fixes it?**
Their seat in the currently selected organization lacks Claude Code. An Owner can assign a seat that includes it. A member who also belongs to another organization can click **Switch organization** on that page.

**Why can't members find `/web-setup` in the Claude Code CLI?**
`/web-setup` connects GitHub from the terminal using the GitHub CLI token. Team and Enterprise plans hide it by default, since the Quick setup toggle remains off until an Owner turns it on. Members connect GitHub from the browser in the meantime.

**Can other organization settings hide the command?**
Yes. With the `allow_remote_sessions` policy off, the command is hidden and submitting it returns `Cloud sessions are disabled by your organization's policy`. Claude Code versions before v2.1.268 answered `Unknown command: /web-setup` in that case. It is likewise hidden in an Enterprise organization that has Zero Data Retention enabled or the HIPAA configuration applied.

**Members connected in the browser, yet a private repository is missing. Why?**
A browser connection lists a private repository only if the Claude GitHub App has access to it. The app must be installed on the GitHub account or organization that owns the repository, from https://github.com/apps/claude/installations/new, and given access to that repository. Members can ask a GitHub organization owner to install or approve it.